**A result mistaken for another tool's output**

No error comes back, yet the model tells the user about text it found in a server tool's or MCP connector's output and then waits. With async tools on the Claude Messages API, a supporting model such as `claude-opus-5-6` might react this way when the outcome of a running call is delivered at the wrong point. The API permits that timing, so the application has to avoid it. Send the late result after the next unpaused response, and not together with a response that has an unfinished server-side call and `stop_reason` `pause_turn`.